Suppose a developer maintains a Claude-powered coding assistant whose reference file says nothing about a dozen minor build tools. She has been adding one tool per round, rerunning the eval, and waiting. At this pace the backlog will outlast her budget.

The `/claude-api hillclimb` workflow, which improves an app by repeatedly changing it and rescoring it on a fixed eval, has a move for this: the one-shot breadth pass. She drafts minimal coverage for every uncovered dimension in parallel, here a short entry for each missing build tool, and applies all the drafts at once. Then she runs the eval on the combined change.

The payoff is reach. A breadth pass covers more ground in one round than the serial loop will in ten, since the serial loop goes after the worst failure bucket first and never reaches the small ones.